**Giving Claude a way to pause, with three keys (TypeScript, Ruby)**

Ten minutes as the longest single wait is written as `max_wait_seconds: 600`. The API tells Claude this limit, and your own code applies it while a slow tool call is still in progress under async tools. Add `name: "wait"` and a `type`, and the declaration is complete as a literal in the Ruby and TypeScript SDKs. Ruby writes a hash in `tools`:

```ruby
{type: "wait_20261101", name: "wait", max_wait_seconds: 600}
```

TypeScript places the matching object in an `Anthropic.ToolUnion[]`:

```typescript
{ type: "wait_20261101", name: "wait", max_wait_seconds: 600 }
```

The result is the wait tool, type `wait_20261101`.